Amazon Bedrock, Amazon Bedrock (bedrock-runtime), and Claude Platform on AWS are the three AWS offerings that carry Claude Haiku 5.5. Each has its own model ID for it:

| Platform | Model ID |
| :---- | :---- |
| Amazon Bedrock | `anthropic.claude-haiku-5-5` |
| Amazon Bedrock (bedrock-runtime) | `global.anthropic.claude-haiku-5-5` |
| Claude Platform on AWS | `claude-haiku-5-5` |

Of the three, only Claude Platform on AWS uses the same ID as the Claude API.